**`auto` compared with `always_ask`**

`auto` and `always_ask` are permission policies, the rules that govern approval of an agent's tool calls in Claude Managed Agents on Amazon Bedrock (beta). They differ in how many results a call can have. With `auto` there are three: the call runs without your approval, it waits for your approval, or it is denied. With `always_ask` there is one, since every call waits until you approve it. The second policy is written as:

```json
{"type": "always_ask"}
```